The review-contract skill in Anthropic's Legal Productivity Plugin gives reasons for establishing two things early in its analysis. The contract type, whether SaaS agreement, professional services, license, partnership, procurement or another kind, affects which clauses are most material. The user's side, such as vendor, customer, licensor, licensee or partner, "fundamentally changes the analysis", according to the skill. Its example is that limitation of liability protections favor different parties.